**Finding which git Claude Desktop uses on a Windows device**

A Windows device can have several git installations, each with a separate system-level configuration file, so a setting meant for a plugin marketplace clone can end up in the wrong one. Claude Desktop on 3P runs whichever `git` comes first on the user's `PATH`. To see that installation's system-level settings and the file path behind each of them, run the following in the user's own terminal:

```powershell
git config --system --show-origin --list
```